Every quarter, a finance analyst at a furniture maker downloads payroll figures from Gusto, pastes them into a spreadsheet and draws charts by hand. He wants to see trends without moving files between programs.

The Gusto plugin, listed in the Claude marketplace on claude.com, addresses that routine. It connects Claude to a Gusto account, and its listing describes three activities: asking questions in natural language, building custom reports, and creating charts to uncover trends and insights. Natural language means ordinary sentences, so the analyst would type a question about payroll or people data in plain words. According to the listing, all of this works with "no exports or tool-switching required." For the analyst, that claim means the questions, reports and charts happen in Claude, without the download step that he repeats each quarter.